**Calling Update Slack Channel with curl**

Update Slack Channel, the beta Claude API endpoint that changes a Slack channel's Claude Tag settings, can be called from a shell with curl. Here `$ID` holds the channel identifier starting with `slch_`, and the API key in `$ANTHROPIC_API_KEY` is sent as a bearer token. The settings to change go inside the `settings` object, which is empty in this example.

```bash
curl https://api.anthropic.com/v1/organizations/claude_tag/slack_channels/$ID \
    -H 'Content-Type: application/json' \
    -H 'anthropic-version: 2026-10-21' \
    -H 'anthropic-beta: experimental-claude-tag-2026-10-21' \
    -H "Authorization: Bearer $ANTHROPIC_API_KEY" \
    -d '{
          "settings": {}
        }'
```